Doctolib, the European healthcare company, saw two delivery measures move between January and September 2026, according to Anthropic's case study of its Claude Code use. The average Doctolib engineer handled 47% more pull requests over those months. Change lead time across Doctolib engineering fell by 25% in the same period. The case study sums this up as teams shipping more while each change spends less time waiting.